**Two places a web tool can say no in self-hosted Claude Managed Agents**

An agent that searches or reads the web meets two separate checks on a self-hosted Claude Managed Agents server. Knowing which one fired tells you who has to act.

The first check compares the agent's definition with the server's `web_tools` settings. While the two disagree, you get a `400` error both when you save the agent and when you start a session with it. Either side can give way: edit the agent, or edit the server settings. Read the error message to its last words, because the cause is stated there.

- An ending such as `web_search is turned off` means the server has web tools disabled. An operator can turn them on, or the agent's author can put `"enabled": false` in the agent's entry for that tool.
- A message that names a disallowed domain or a maximum content size means the agent asks for more than the server's limits on what agents can read. Bring the agent back inside those limits.

The second check happens later, in a session that started normally. The `web_fetch` tool retrieves only URLs that came from certain sources, and it reports `url_not_in_prior_context` for one that doesn't qualify. This is the client's job to fix: include the URL in a user message. Should the fetch keep failing after that, see whether the page redirects to a different site, and if so supply the final address in place of the original.

A quick way to separate the two: a `400` on save or session start points to a configuration mismatch, whereas `url_not_in_prior_context` points to how the URL reached the conversation.